A Zoom API error with code 429 and the message "Too many concurrent requests. A request to disassociate this user has already been made." concerns overlapping calls on a user resource. Zoom permits a single DELETE at a time for one userId, and while a POST to `/v2/users` is in progress, GET/PATCH/PUT/DELETE requests are blocked until it finishes. The Zoom Plugin's rate-limits reference, in Anthropic's knowledge-work-plugins repository, calls these rules lock-key limits.